**Q: Our Claude API federation rule is enabled for several workspaces, so the token it issues covers all of them at once, right?**

It doesn't. A workload identity federation rule binds an external OIDC identity to Anthropic and mints an OAuth access token, and that token is scoped to a single workspace where the rule is enabled. When the rule is enabled for more than one workspace, the caller chooses which workspace at exchange time.

If your rule is enabled through `workspace_ids` or `applies_to_all_workspaces`, another condition applies: the target service account must be a member of the chosen workspace. It is implicitly a member of the default workspace. Rules carrying only the legacy `workspace_id` binding do not enforce that membership.